# Questions and Answers: Planning a Course Sequence with Claude

**Can Claude help decide the order of topics in a course?**
Yes. Attach the syllabus in a Claude chat and ask about the order. Claude draws a dependency graph, meaning a map of which topics require which earlier ones, right in the conversation. It shows the weeks locked by real prerequisites and the weeks that can be rearranged freely.

**Is the graph just a picture, or can it be explored?**
It can be explored. Clicking a topic brings up a panel with three things: the topics that come before it, the topics it unlocks, and the way major textbooks handle that point in the sequence. In a macroeconomics course, that means seeing how books such as Mankiw and Blanchard order the material. Each ordering decision thus gets a second opinion.

**Can students use the map too?**
The map a teacher used for planning doubles as a study map for students. Ask Claude to turn the dependency view into an artifact, the form in which it can be handed on to the class. The teacher's Claude plan determines whether the artifact can be shared and how.

**Does this only work for a syllabus?**
No. Asking Claude which items depend on which suits any material being sequenced. An onboarding path, a training plan, and a reading list in which some items build on earlier ones are all candidates for the same question.